**Carbone Skill: syntax coverage**

The Carbone Skill, the official Claude marketplace plugin for the Carbone declarative templating language, covers what its listing calls the full syntax. Two tag forms are named explicitly, data tags and complement tags:

```
{d.path}
{c.path}
```

The first line, beginning with `d`, is a data tag. The second, beginning with `c`, is a complement tag. The skill's syntax coverage also takes in aliases, i18n (internationalization) translations and in-template options.